`team_chat:update:chat_control` is the granular OAuth scope for starring or unstarring a channel or a contact user in Zoom Team Chat. It is one of two scopes in the Chat Sessions group; the other, `team_chat:read:list_user_sessions`, covers listing a user's chat sessions. Both come with admin forms, `team_chat:update:chat_control:admin` and `team_chat:read:list_user_sessions:admin`. The pairings are recorded in `granular-scopes.md` within the Zoom plugin of Anthropic's `knowledge-work-plugins` repository.